The `cold-start-interview` skill of the privacy-legal plugin, in Anthropic's claude-for-legal GitHub repository, closes its notice to non-lawyer users with the words "This isn't a disclaimer." It describes the notice as the plugin knowing the difference between what it is good at (research, organization, structure) and licensed legal judgment about the user's specific situation, which it says a tool can't give. The skill adds: "A few hours of a lawyer's time at the right moment is usually cheaper than the mistake."